Dispatchers at a recycling company report that Claude can't fetch a single pickup route since this morning's certificate change. The developer looks at the deployment and finds nothing that seems wrong.

This symptom matches an untrusted server certificate on an MCP tunnel in Claude Enterprise. The tunnel's proxy can't detect a certificate that the tunnel doesn't trust, so the tunnel stack looks healthy while each request fails.

Since the running stack won't reveal the problem, test every server certificate that you issue before you deploy it. First confirm that the certificate authority (CA) is active on the tunnel. Then use OpenSSL 3 to check three things: trust (`tls.crt: OK`), a `DNS:` entry for each route's hostname or the tunnel domain wildcard, and a matching key with no passphrase prompt. A renewal includes the same check, and continues only if the new certificate passes.